**Q: We have staging and production workspaces. What decides which one an MCP tunnel lives in? I need to retire the one I made for testing.**

The workspace that was selected in the Claude Console when the tunnel was created decides it. MCP tunnels, the Claude Platform research preview feature that routes traffic to MCP servers in your private network, are workspace-scoped. If staging was selected when you clicked **New tunnel**, the tunnel belongs to staging. If production was selected, it belongs there, even if you only meant it as a test.

To retire it, open the MCP tunnels page, choose that same workspace in the sidebar workspace picker, open the tunnel's row menu, and select **Archive**. This takes the organization's admin role, applies immediately, and is permanent.